A request that shows up at your proxy through a Claude Enterprise MCP tunnel didn't necessarily come from Anthropic. Internet callers are shut out because Anthropic restricts access to the tunnel, yet a system that sits on the path between Anthropic and the proxy can send requests of its own. Encryption on that path, the TLS session, doesn't establish who sent them. This remaining threat is called injected requests, and the defense is caller authentication on every MCP server.